A general manager sees a price that looks high and calls the estimator in to explain it. The estimator does not want to rebuild the whole calculation at the manager's desk.

The internal cost-basis sheet from the quote-build skill in Claude for Manufacturing is meant for this meeting. It holds the full cost buildup with every source cited, the comparables (prior jobs used as reference points) and how they differ, the margin applied, and every assumption made. The estimator hands it over and defends the price without re-deriving it.

The sheet also carries the figures block. This lists every count of orders, lines and comparables, and every extended figure, each with the filter or arithmetic behind it. The figures block is internal only and never appears in the customer quote.